`tool_result` blocks carry tool output back to Claude in the Messages API, and a text block should never come immediately after one. When user text follows every result, the history shows user input after each tool use, and Claude matches that pattern by ending its turn, which can yield an empty response with `stop_reason: "end_turn"`. Send the result alone, as in this Python message:

```python
{
    "role": "user",
    "content": [
        {"type": "tool_result", "tool_use_id": "toolu_123", "content": "6912"}
    ],
}
```